Outside counsel and an operating partner are working on the same acquisition and want to agree on who reviews what. Two workstreams in the `dd-checklist` skill, from the private-equity plugin in Anthropic's anthropics/financial-services repository, map onto their roles, and each has six items.

Legal due diligence covers corporate structure and org chart; material contracts with customers, suppliers and partners; litigation history and pending claims; the IP (intellectual property) portfolio and its protection; regulatory compliance; and employment agreements and non-competes.

Operational due diligence covers management team assessment; organizational structure and key person risk; IT systems and infrastructure; supply chain and vendor dependencies; facilities and real estate; and insurance coverage.

Suppliers therefore appear on both lists: counsel would find supplier contracts under the legal workstream, while the operating partner would find vendor dependencies under the operational one.